Priya leads a small game studio, and she has noticed that some teammates' Claude Code sessions open with a classifier deciding which actions go ahead. Reminding people in chat to switch it off hasn't worked.

What she is seeing is auto mode, the permission mode in which a classifier blocks or allows what Claude does. The Claude Code setting `disableAutoMode` takes it away in two places. Auto mode disappears from the list of modes that `Shift+Tab` cycles through. A session that would have begun in auto mode opens in `default` mode instead, whether the request came from the `--permission-mode auto` flag, from a settings file, or from the built-in default.

```json
{
  "disableAutoMode": "disable"
}
```

Priya can commit this in the project's `.claude/settings.json`. Managed settings are the place where teammates can't override it.